# Questions and Answers: Moving to Narrower Zoom Scopes

These answers follow the OAuth skill of the partner-built Zoom plugin in Anthropic's knowledge-work-plugins repository. Zoom OAuth scopes limit API access and come in two types, broad Classic scopes and more specific Granular scopes.

**When does the skill recommend Granular scopes?**
It names three cases: when only specific permissions are needed, when implementing the principle of least privilege, and when building security-sensitive apps.

**When are Classic scopes still the advice?**
They suit apps that need broad access such as full meeting management, developers who prefer simpler scope management, and legacy app migration.

**How specific can a Granular scope be?**
It can target one operation on one data type. `meeting:write:invite_links:admin` creates invite links for the account, and `recording:delete:recording_file:admin` deletes recording files account-wide.

**Can each Classic scope be swapped for a single Granular one?**
Not always. The Granular equivalent of `meeting:read` is the pair `meeting:read:meeting:user` and `meeting:read:list_meetings:user`. The equivalent of `meeting:write:admin` is `meeting:write:meeting:admin` plus `meeting:write:settings:admin` plus more.

**What happens if a token lacks a scope that an endpoint needs?**
Zoom returns error 4711, a scope mismatch. The skill's example is a POST to `https://api.zoom.us/v2/users/me/meetings` made with a `meeting:read` token when `meeting:write` is required.

**How is error 4711 resolved?**
For S2S OAuth and Chatbot apps, add the required scope in Zoom Marketplace. For User OAuth and Device Flow, request it in the authorization URL. Then re-authorize the user to grant the new scopes.